**The full JSON that points a device's Claude Code at Claude for Government**

Sending a device's Claude Code users to the agency's Claude for Government sign-in takes four top-level keys and nine environment variables. None of the nine may be dropped, and neither may the two `forceLogin` keys or the `env` block. The fourth key matters where Claude Desktop also runs. The setup is in early access and needs version 2.1.336 or later.

```json
{
  "forceLoginMethod": "gateway",
  "forceLoginGatewayUrl": "https://<claude-for-government-host>/gateway-api",
  "env": {
    "CLAUDE_CODE_DISABLE_NONESSENTIAL_TRAFFIC": "1",
    "DISABLE_TELEMETRY": "1",
    "DISABLE_ERROR_REPORTING": "1",
    "CLAUDE_CODE_DISABLE_OFFICIAL_MARKETPLACE_AUTOINSTALL": "1",
    "ANTHROPIC_CUSTOM_HEADERS": "",
    "CLAUDE_CODE_EXTRA_BODY": "",
    "CLAUDE_CODE_EXTRA_METADATA": "",
    "NODE_TLS_REJECT_UNAUTHORIZED": "1",
    "NODE_EXTRA_CA_CERTS": ""
  },
  "parentSettingsBehavior": "merge"
}
```

With the host placeholder filled in, this document is saved as Claude Code's `managed-settings.json`.